Four platforms appear in a pair of Claude marketplace example prompts about resizing video and varying a social post. Three are named in "Create social variations of this post for Instagram, LinkedIn, and TikTok," and the fourth in "Resize this video for YouTube shorts." Both prompts come from the listing for Adobe for Creativity, which presents video resizing and social variations as uses of that plugin.